**When I send a Claude Code session to the background with `/bg`, does it fall back to default permissions? And what happens to the empty sessions I leave behind when I press `←`?**

Claude Code 2.1.141 (May 13, 2026) changed both behaviors. Background agents launched with `/bg` or `←←` used to revert to the default permission mode. From that release they preserved whichever permission mode was current when you backgrounded them.

As for the leftovers, 2.1.141 had the daemon automatically retire them after 5 minutes. That cleanup applied to background sessions left over from `←` that were both empty and idle, so you don't have to remove those by hand.